Claude Fable 5.1 formats its output sparingly on its own. That matters if your prompt carries a strict anti-Markdown passage, one that demands prose and restricts lists, bold and italics, because on some models such a passage can suppress structure the content needs. For Claude Fable 5.1, either delete the passage or replace it with a shorter formatting rule.